You started Claude Code with a plugin you're developing, changed one of its skill or agent files while the session was open, and want the session to use the new version. A plugin here is a directory of components such as skills, agents, hooks, and MCP servers. The way to pick up mid-session edits to those files is to run `/reload-plugins` in the session.